An administrator at an alignment research center juggles a changing roster. Visiting scholars come and go, he can't tell how much Claude API usage the team is running up, and the center has doubled in size since Anthropic granted it free credits.

Keeping External Researcher Access Program credits in one Claude Console organization addresses the first two problems. The program, which supports high-priority AI safety and alignment research, allocates an approved group's credits to a single organization ID. That arrangement lets him add or remove collaborators as needed, monitor usage across the team, and ensure compliance with Anthropic's policies.

The growth calls for another step. When a research program's needs change significantly, it should submit an updated application to discuss possible adjustments to its allocation. The application form is at https://forms.gle/pZYC8f6qYqSKvRWn9.